**Is there an `async: true` flag on the request, or how does the Claude API learn that a tool call isn't finished? I'm wiring up a staging check that gates a release.**

The signal is in your reply to the call. With async tools, on a model that supports them, a call to a custom tool turns async when the first `tool_result` you send for it is a running result, meaning it has `"status": "running"`:

```json
{
  "type": "tool_result",
  "tool_use_id": "toolu_01",
  "content": "Started job 12. The tests are still running.",
  "status": "running"
}
```

Be careful with that release gate. While the check is still running, Claude can call a risky tool, such as a deploy or a payment, before the check or approval has passed. Your own code has to enforce the gate.